**Before I raise the tool-call concurrency on `EnvironmentWorker`, what could overlap with what?**

For self-hosted Claude Managed Agents (beta), `max_concurrent_calls` (TypeScript: `maxConcurrentCalls`; Go: `MaxConcurrentCalls`) caps how many of a session's tool calls run simultaneously. At the default of 1, nothing overlaps.

Above 1, calls from different session threads run concurrently, so your tools must be safe to call concurrently. Calls within one thread still go one at a time, with one exception: sessions with async tools. There, only calls to the same built-in tool are kept one at a time, and `write` and `edit` count as a single tool for that purpose.

To remove the cap, set `None` in Python, `null` in TypeScript, or `-1` in Go.